In Claude Code, the `claude-api` skill's `preserved-thinking-migration` subcommand follows a fixed sequence of five steps when it checks an integration for edits that invalidate `thinking` blocks:

1. Scope
2. Find
3. Measure
4. Fix
5. Report

The order runs from checking whether the integration is affected, through locating the edits and measuring their effect, to replacing them and summarizing the outcome. Preserved thinking, the rule behind the check, keeps a `thinking` block valid only while the `system` prompt, `tools`, and earlier messages stay the same.